**Q: For a quick prototype, is it fine to run Claude's bash tool commands directly on my laptop under my admin account? I write the prompts myself.**

Set up isolation first. The bash tool (`bash_20250124`) on the Claude API is a client tool, which means Claude only requests commands and your application executes whatever it requests. Treat each of those commands as untrusted input.

Two choices follow from that. Host the bash session in an isolated environment, such as a container or a virtual machine. Then run it as the least-privileged user that can still do the work. Command validation is worth adding on top, but a simple check is a tripwire for obvious mistakes, and isolation is the real control.